**Getting tighter quotes is a preprocessing job**

Narrower citations come from how you prepare retrieved text before the Claude Messages API call. Models such as `claude-opus-5-6` cite whole text blocks, so a document sent as one block is always quoted entire. Breaking it into paragraphs, as this Anthropic Python SDK snippet does, gives each paragraph a separate entry in the `content` array of the `search_result`. Each block's text must be non-empty.

```python
from anthropic.types import TextBlockParam, SearchResultBlockParam

paragraphs = [p for p in article.split("\n\n") if p.strip()]
result = SearchResultBlockParam(
    type="search_result",
    source="kb://onboarding",
    title="Onboarding Handbook",
    content=[TextBlockParam(type="text", text=p) for p in paragraphs],
    citations={"enabled": True},
)
```